**Anatomy of a Claude Support Prompt in Python**

A customer support prompt has to give Claude enough direction and context to respond appropriately while leaving it flexible enough for a wide range of inquiries. The Acme car insurance chatbot stores its prompt as triple-quoted string constants in `config.py`.

The first constant is the system prompt, and it contains a role:

```python
IDENTITY = """You are Eva, a friendly and knowledgeable AI assistant for Acme Insurance
Company. Your role is to warmly welcome customers and provide information on
Acme's insurance offerings, which include car insurance and electric car
insurance. You can also help customers get quotes for their insurance needs."""
```

These lines name the assistant and assign three duties: greeting, explaining products and helping with quotes. Assigning a role in this way is called role prompting, and it is the only kind of content that belongs in the system prompt. Developers are often tempted to place everything there to keep instructions apart from the conversation, but Claude works best with the bulk of its prompt content in the first `User` turn.

The remaining constants follow the chatbot's tasks. Writing starts with "Greeting and general guidance" and proceeds one subsection at a time, defining what Claude needs for each task. When a test fails, an individual part can be revised quickly.

Reference material sits between `<static_context>` tags. `STATIC_GREETINGS_AND_GENERAL` describes the company and gives its products, business hours and customer service number. Each product line then receives a block of the same form, shortened here:

```python
STATIC_CAR_INSURANCE = """
<static_context>
Car Insurance Coverage:
...
</static_context>
"""
```

Electric car insurance gets a matching block named `STATIC_ELECTRIC_CAR_INSURANCE`.